A real-estate chat assistant condensed a long conversation without trouble, but the buyer's next question failed. The 400 validation error says `compaction` is not one of the expected content block types, and the developer suspects she stored the block wrongly.

The missing piece is a header. On-demand compaction on the Claude API is a beta that returns a summary as a `compaction` block, and `compact-2026-09-04` is needed on the compaction request and on every later request carrying that block. When the compaction request lacks it, the 400 says the parameter `requires anthropic-beta: compact-2026-09-04`. When a later request lacks it, the error is the one she saw, which never mentions the header.

In Python, she passes the beta on ordinary turns too, where `history` begins with the block:

```python
response = client.beta.messages.create(
    model="claude-opus-5-6",
    max_tokens=8192,
    betas=["compact-2026-09-04"],
    messages=history,
)
```